**`/invoke` in the Google Cloud Update Agent path**

The `/invoke` segment divides the Update Agent URL for Managed Agents (beta) on Google Cloud (Anthropic managed). Before it come the project, the location `global` and the workspace ID. After it comes the normal API path, `/v1/agents/$AGENT_ID`:

```
/v1/projects/$ANTHROPIC_GOOGLE_CLOUD_PROJECT/locations/global/workspaces/$ANTHROPIC_GOOGLE_CLOUD_WORKSPACE_ID/invoke/v1/agents/$AGENT_ID
```

The workspace is named in this path, and the request sends no `anthropic-workspace-id` header.